Before launching a receipt-scanning feature, a finance app developer named Owen is asked how much of each request the pictures will use up. He has been guessing from file size in kilobytes, and the guesses feel arbitrary.

In the Claude API, each image counts as tokens based on its dimensions. The formula is tokens = ⌈width / 28⌉ × ⌈height / 28⌉, where the brackets mean that each division is rounded up to a whole number before multiplying. For a receipt photo 1000px wide and 750px high, 1000 / 28 rounds up to 36 and 750 / 28 rounds up to 27, which gives 36 × 27 = 972 tokens. Owen can compute this in Python:

```python
import math

tokens = math.ceil(1000 / 28) * math.ceil(750 / 28)  # 972
```

When a request carries several receipts, he applies the formula to each image and adds the results.